**I need my Claude Managed Agents session to start on a particular branch, or sometimes one exact commit. Does the mount always give me the default branch?**

Only when you say nothing. The `github_repository` resource in Claude Managed Agents (beta) has an optional `checkout` field (`Checkout` in C# and Go), and omitting it checks out the repository's default branch. The field takes one of two shapes: `{"type": "branch", "name": "main"}` for a branch, or `{"type": "commit", "sha": "..."}` for a commit, with the SHA filled in. Here is a Python resource that selects a branch:

```python
{
    "type": "github_repository",
    "url": "https://github.com/org/repo",
    "checkout": {"type": "branch", "name": "main"},
}
```